When disk space runs low, but hasn't run out, on a Docker Compose install of self-hosted Claude Managed Agents, avoid pruning volumes, which can destroy live sessions' files. Save what you want from sessions that are finished or past the idle limit, because the cleanup is irreversible. Archive the finished ones through your API client. A stack with a custom project name needs it exported as `COMPOSE_PROJECT_NAME`. From the directory containing `docker-compose.yml`, the command that removes archived and idle-expired session volumes is:

```bash
docker compose exec sandbox cma-clean-workspaces now
```